**Q: I'm new to this. What does the header script for Claude Code actually need to output, and where does it live? We use a Claude apps gateway behind a proxy.**

The script named by the `customHeadersHelper` settings key must be executable, installed on each developer machine, and must print the header as JSON. This example, saved as `/usr/local/bin/gateway-headers.sh`, prints an `X-Workspace-Token` header:

```bash
#!/bin/sh
token=$(get-workspace-token) || exit 1
printf '{"X-Workspace-Token": "%s"}\n' "$token"
```

`get-workspace-token` is a placeholder, so replace it with the command that issues your token. Claude Code reruns the script to refresh the short-lived token that the proxy in front of the Claude apps gateway requires. The feature needs Claude Code v2.1.341 or later on the developer machine.